A coding agent for a payroll web app judged a one-line config change too easy to review, made it, and broke the build. The developer wants the first change on any task checked, however small, while file browsing stays unrestricted.

With the beta advisor tool, where an executor model consults a stronger advisor model, Anthropic's system prompt text includes a rule for this. It appears in the alternative block for Claude Haiku 4.5 coding workloads and in the checkpoint for Opus executors observed under-calling:

```text
Hard rule: your first write_file, edit_file, or state-changing bash call on a task must be preceded by an advisor call in the same or an earlier turn. Read-only orientation commands (ls, cat, grep, find) are not state-changing. This is a checkpoint, not a difficulty judgment. It applies to one-line edits too.
```

The trigger is the first change, so perceived difficulty plays no part.